When a seasonal team disbands, a ski resort's identity tool withdraws that group's setting on a lift-operations plugin. The first attempt ended in a `500`, the retry returned `404`, and the tool paged an engineer at midnight.

The page was probably needless. The call removes an installation setting, the record of who can use an organization-owned plugin, through the Plugins API for Claude Enterprise organizations:

```http
DELETE /v1/organizations/plugins/{plugin_id}/installation_settings/{target}
```

After a `500`, a `503` or a lost response, the first request may have succeeded anyway. If it did, repeating it returns `404`. The same holds for deleting a plugin with `DELETE /v1/organizations/plugins/{plugin_id}`.

The tool should count that `404` as success, on one condition: the IDs in the request are right. A mistyped ID also yields `404`, because the resource is not found.